Oksana leads a small mobile team. After a Claude Code session goes strangely, she wants a copy of the report and the full conversation on her own disk so she can walk her teammates through it. So far she has been pasting terminal output into a text file.

In Claude Code v2.1.299 or later, `CLAUDE_CODE_ENABLE_SHARE_BUNDLE` changes where the `/share` command puts its output. With the variable set to `1`, `/share` saves its report and the whole session transcript to a local archive under `~/.claude/feedback-bundles/` instead of sending the report to Anthropic.

```bash
export CLAUDE_CODE_ENABLE_SHARE_BUNDLE=1
claude
```

She then runs `/share` in the session and collects the archive from that folder. One limit applies: if her organization's policy turns off `/share`, this variable can't turn the command back on.